An associate reviewing a long credit agreement wonders whether an AI assistant can work from how the document is actually organized, with its sections, definitions and internal references, or whether it only sees a stream of words. Definely's listing in the Claude marketplace speaks to this question. According to the listing, Definely's MCP server, the server that supplies the plugin's tools to an assistant, "gives AI assistants live, deterministic access to contract structure." The two qualities that Definely claims are that the access is live and that it is deterministic. The plugin's tool list shows what structure means here, with names such as `get_document_table_of_contents`, `get_containing_section` and `get_list_of_defined_terms`. The associate can add Definely to Claude from its listing among the marketplace's plugins.